When a web page running Zoom Probe SDK diagnostics is about to unload, or the user is about to navigate away, any diagnostics still active should be stopped first. The advice is worded with "always" and covers both unload and navigation. It comes from the cleanup and upgrade step of the Probe SDK 5-Minute Preflight Runbook, which Anthropic's knowledge-work-plugins GitHub repository carries inside its partner-built Zoom plugin.